**Security Validation hook pattern**

Security Validation is Pattern 1 in the hook patterns reference of Anthropic's plugin-dev plugin for Claude Code. It blocks dangerous file writes with a prompt-based hook on the PreToolUse event, using the matcher "Write|Edit". The prompt includes `$TOOL_INPUT.file_path` and lists three checks: the path is not in /etc or system directories, is not .env or credentials, and contains no '..' traversal. It asks for 'approve' or 'deny' in return.

```json
{
  "PreToolUse": [
    {
      "matcher": "Write|Edit",
      "hooks": [
        {
          "type": "prompt",
          "prompt": "File path: $TOOL_INPUT.file_path. Verify: 1) Not in /etc or system directories 2) Not .env or credentials 3) Path doesn't contain '..' traversal. Return 'approve' or 'deny'."
        }
      ]
    }
  ]
}
```